# Requirements for testing an iOS app from Projects

Testing an iOS app from Projects in Claude Code Desktop requires Claude Desktop v19.28495.0 or later. That comes in addition to the usual requirements of the iOS Simulator pane (public beta): a Mac with macOS 15 or later and Xcode with the iOS platform installed. On Team and Enterprise plans, Remote Control, the feature that lets Claude work on your Mac instead of in the cloud, must be on for the organization. The pane isn't available with a third-party provider or in Enterprise organizations that have a HIPAA configuration enabled.